**The `role` field of `claude_code_security_scan_project_member_updated`**

`role` is an optional field, a string or null, on the Compliance API activity `claude_code_security_scan_project_member_updated`, which logs changes to a person's access to a Claude Code Security scan project. It gives the role granted to the member: full, view_triage, or view. For revocations the field is omitted. The activity is listed through `GET /v1/compliance/activities`, where `member_id` identifies the person who holds the role.